**Extended thinking and the Claude 4.7 cutoff**

Extended thinking is the Claude API mode requested with `thinking: {"type": "enabled"}`. Support for it stops at Claude 4.7: that version and later models answer such a request with HTTP 400, error type `invalid_request_error`, and this message:

```text
"thinking.type.enabled" is not supported for this model. Use "thinking.type.adaptive" and "output_config.effort" to control thinking behavior.
```

The replacement is adaptive thinking, selected with the `adaptive` type, while `output_config.effort` controls thinking behavior.